"Check nullptr Before Use" is one of the critical timing rules in the Zoom plugin's guide to the Zoom Video SDK for Windows, kept in Anthropic's knowledge-work-plugins repository. It says to test an SDK object for `nullptr` before calling a method on it. The example stores the result of `user->GetVideoCanvas()` and subscribes only if the `IZoomVideoSDKCanvas*` is non-null.

```cpp
IZoomVideoSDKCanvas* canvas = user->GetVideoCanvas();
if (canvas) {
    canvas->subscribeWithView(hwnd, aspect, resolution);
}
```